A frontend developer turned off a company plugin in Claude Code some weeks ago. This morning it is loading again, and her attempt to disable it from the shell fails with:

```
Plugin "<name>@synced" is required by your organization and can't be disabled here. Contact your admin to change it.
```

Her organization has marked the plugin as required on claude.ai. Plugins from a claude.ai account sync to Claude Code as `<name>@synced`, and most can be switched off one at a time. A required plugin is the exception: it loads even when the user disabled it earlier, and `claude plugin disable` refuses to act on it.

To see which plugins fall in this group, she can run `claude plugin list`, where each one is marked `required by your org`. Changing the requirement means contacting her admin.